A worse eval score for the folded version is the one result that justifies keeping a subagent as it was, under the approach Anthropic recommends. That test requires a small end-to-end eval built beforehand, and it is applied to a single subagent at a time, with the whole cycle then repeated. The process closes Anthropic's October 22, 2026 article "Building agents: When to fold subagents into your main agent loop."